**Q: What is Levels? I saw the name among the connectors you can add to Claude.**

Levels is a service built around metabolic health data. It connects three kinds of information about a person: readings from their continuous glucose monitor, their food logs, and their lab results. According to Levels' listing in the Claude marketplace, the point of putting these together is that the user can see how their choices affect their metabolic health. What you saw is the Levels connector, which brings that same glucose, meal and lab data into Claude so that a Levels user can ask questions about it in plain language and log new entries from the chat.